Manager 11 is a football management game by Rye Smith of Spruik Co. Smith first dreamed it up as a teenager and kept returning to the idea for years. The game is the subject of a session at Code with Claude, and the description of that session says that Claude made it real. The same description calls Manager 11 "a complex, living game" that one founder took from vision to shipped product using AI.